Projects protected with trusted devices are among the claude.ai projects that the Admin API's project tag endpoints can't reach. A request for such a project returns a `404` error. These endpoints, in beta for eligible Claude Enterprise organizations, read and set project tags: labels such as `cost_code` = `CC-4410` by which reports group usage and cost. An Admin API key can read and set tags on private projects, but that reach doesn't extend to a project with trusted-device protection.